A folder that the user hasn't connected is out of reach for local file access from a cloud session, and even a connected folder can be read or written only with the permissions already set. The route to those files also closes when the desktop app isn't running. The same dependency covers local connectors, along with any plugins that use them. For all of these, Claude Cowork relies on Claude Desktop being open on the user's computer.